# Code review: content blocks from an MCP file tool

This review covers two blocks produced by a Model Context Protocol (MCP) server that targets schema version 2026-07-28.

**Block 1, as submitted**

```json
{
  "type": "resource",
  "resource": {
    "uri": "file:///example.png",
    "mimeType": "image/png",
    "data": "<base64>"
  }
}
```

The block mixes two shapes. `type: "resource"` makes it an `EmbeddedResource`, whose `resource` field must be `TextResourceContents` or `BlobResourceContents`. Binary contents use `BlobResourceContents`, which requires `uri` and `blob`, a base64-encoded string of the item's binary data. `mimeType` (if known) and `_meta` are optional there. Rename `data` to `blob`:

```json
{
  "type": "resource",
  "resource": {
    "uri": "file:///example.png",
    "mimeType": "image/png",
    "blob": "<base64>"
  }
}
```

The name `data` belongs to `ImageContent`, the block for an image provided to or from an LLM. If that was the intent, send `type: "image"`, base64 `data` and `mimeType`, all three required, with `annotations` and `_meta` as optional extras.

**Block 2, as submitted**

```json
{
  "type": "resource",
  "resource": {
    "uri": "file:///project/src/main.rs",
    "mimeType": "text/x-rust",
    "text": "fn main() {\n    println!(\"Hello world!\");\n}",
    "annotations": { "priority": 0.7 }
  }
}
```

`annotations` is nested one level too deep. On an `EmbeddedResource` it is a sibling of `resource`:

```json
{
  "type": "resource",
  "resource": {
    "uri": "file:///project/src/main.rs",
    "mimeType": "text/x-rust",
    "text": "fn main() {\n    println!(\"Hello world!\");\n}"
  },
  "annotations": {
    "audience": ["user", "assistant"],
    "priority": 0.7,
    "lastModified": "2025-05-03T14:30:00Z"
  }
}
```

One caution applies to both fixes: the tool cannot assume a particular presentation, since rendering an embedded resource for the LLM or the user is up to the client.